About 91,000 input tokens were added to every request when a 1,862-row public CSV was pasted into the prompt in an Anthropic test that ran without prompt caching. Claude Sonnet 5 faced 25 aggregate questions (a date filter, group-bys, filtered counts and sums), checked against answers from pandas. The alternative brought the run down to roughly one twelfth of the pasted cost, with a matching pattern on Claude Opus 5. That alternative was a Files API upload queried with code execution, also uncached.